A technical program manager at a university has to explain to a steering committee what stages lie ahead in overhauling the student records application, a monolith that has grown for years. She needs named steps in a clear order. The Code Modernization plugin from the Claude marketplace follows a structured workflow with six of them: assess / map / extract-rules / reimagine / transform / harden. Users begin with `/modernize` and receive an assessment, an interactive map and the business rules mined from the code, which match the first three names. The last name, harden, matches the security hardening that the plugin includes. Alongside the workflow, the plugin uses specialist review agents. She can present the six stages as the outline of the project and note that review agents are part of it.